Sofia builds an MCP (Model Context Protocol) server for a rendering farm. She wants the gateway to see three tool arguments in HTTP headers: a decimal quality factor, a preview flag and a shard index.

SEP-2243 (created 2026-02-04, status Final) lets a server mirror parameters into headers with the `x-mcp-header` annotation, but it MUST only be applied to the primitive types integer, string and boolean. Parameters of type `number` are not permitted, so the quality factor stays unannotated. Integer values MUST lie within JavaScript's safe range, −2^53+1 to 2^53−1, which her shard indexes have to respect. Her `properties` become:

```json
{
  "quality": { "type": "number" },
  "preview": { "type": "boolean", "x-mcp-header": "Preview" },
  "shard": { "type": "integer", "x-mcp-header": "Shard" }
}
```

Had she annotated `quality`, clients on the Streamable HTTP transport would have to reject the whole tool. The current MCP specification is authoritative for anything changed after the proposal's finalization.